**How can I measure how often developers approve the edits Claude Code suggests?**

Use the `tool_actions` object in the Claude Code Analytics API. For four Claude Code tools, it reports how many proposals the user accepted and how many they rejected. The keys are `edit_tool` for Edit, `multi_edit_tool` for MultiEdit, `write_tool` for Write and `notebook_edit_tool` for NotebookEdit.

```json
"tool_actions": {
  "edit_tool": { "accepted": 45, "rejected": 5 },
  "multi_edit_tool": { "accepted": 12, "rejected": 2 },
  "write_tool": { "accepted": 8, "rejected": 1 },
  "notebook_edit_tool": { "accepted": 3, "rejected": 0 }
}
```

The values are counts rather than percentages, so you calculate the rate yourself. In this record, Edit has 45 accepted out of 50 proposals, an acceptance rate of 90%.